**Just want a one-off shell command to dump an RBAC Group's members. Where does the API key go?**

Send the key in the `Authorization` header as a Bearer token. This curl command calls the Claude API's List RBAC Group Members endpoint:

```bash
curl https://api.anthropic.com/v1/organizations/rbac_groups/$RBAC_GROUP_ID/members \
    -H 'anthropic-version: 2026-10-21' \
    -H "Authorization: Bearer $ANTHROPIC_API_KEY"
```

Set the shell variable `RBAC_GROUP_ID` to the group's ID and `ANTHROPIC_API_KEY` to your key before running it. The `anthropic-version` header is optional here. Without a `limit` query parameter the command returns up to 20 members, so check `has_more` in the JSON to see whether more remain. The request is available only to Claude Enterprise organizations.